# Troubleshooting: keys are missing from List API Keys results

**Symptom.** A call to the Claude API's beta endpoint `GET /v1/organizations/api_keys` succeeds, but the list has fewer keys than the organization is known to have.

**Cause 1: only the first page was read.** Without a `limit` query parameter, a page holds `20` items. If the response shows `"has_more": true`, more keys remain. Raise `limit`, which can be anything from `1` to `1000`, or request the next page by sending the response's `last_id` as `after_id`. To go back a page, send `first_id` as `before_id`. A larger `limit` still stops at `1000`, so keep checking `has_more`.

**Cause 2: the missing keys are Admin API keys.** The endpoint leaves these out unless the request asks for them. The `key_types[]` parameter filters by key type and accepts `"legacy_admin"`, `"legacy_workspace"`, `"service_account"` and `"user"`. This curl request asks for the `"legacy_admin"` type:

```bash
curl -G https://api.anthropic.com/v1/organizations/api_keys \
    -d 'key_types[]=legacy_admin' \
    -H 'anthropic-version: 2026-10-21' \
    -H "Authorization: Bearer $ANTHROPIC_API_KEY"
```

**Cause 3: a status filter is narrowing the list.** The `status` parameter selects one of `"active"`, `"archived"`, `"expired"` or `"inactive"`. A request with `status=active` filters for active keys, so a key that has expired or been archived needs a request with its own status value. The parameter is optional and can be removed while investigating.